**Reference Guide: Tool Names in the Lorikeet Plugin for Claude**

Lorikeet is a concierge platform whose AI agents serve the customers of businesses, and its plugin listing in the Claude marketplace shows 24 tool names. This guide sorts them by the subject that each name refers to.

**Workflows.** Four tools concern workflows: `list_workflows`, `get_workflow`, `get_workflow_context` and `get_natural_language_workflow_guidelines`. Three of the four begin with `get_`.

**Tools, integrations, APIs and authentication configurations.** This is the largest group, with eight names. It starts with `list_tools`. Integrations have three entries, all of them list tools: `list_integrations`, `list_integration_endpoints` and `list_integration_instances`. APIs have the pair `list_apis` and `get_api`, and authentication configurations have the pair `list_auth_configs` and `get_auth_config`.

**Guardrails and message checks.** The plugin lists `list_guardrails`, `list_agent_guardrails` and `get_guardrail` for guardrails, and `list_message_checks` for message checks.

**Articles and scrapers.** Each subject has one list tool and one get tool: `list_articles` with `get_article`, and `list_scrapers` with `get_scraper`.

**Phone numbers.** Two names cover this subject, `list_phone_numbers` and `search_available_phone_numbers`.

**Remaining tools.** The last two names are `whoami` and `get_brand`.

Across the 24 names, 13 start with `list_` and nine start with `get_`. The two that follow neither pattern are `whoami` and `search_available_phone_numbers`. In the list-and-get pairs, the list name is plural and the get name is singular, as in `list_apis` and `get_api`.